**macOS permissions prompt keeps reappearing**

The macOS permissions prompt for computer use in the Claude Code CLI asks for Accessibility and Screen Recording, which let Claude click, type, scroll, and see the screen. It can keep coming back because macOS may require a restart of Claude Code after Screen Recording is granted. Quit Claude Code completely and start a new session. If the prompt persists, open **System Settings > Privacy & Security > Screen Recording** and confirm that your terminal app is listed and enabled. CLI computer use needs macOS 14 or later and is in public beta on Team and Enterprise.